"Do I have to learn a new set of commands?" Sam, a junior frontend developer, asks this after a teammate sets up a connection between his coding assistant and the company's package platform. He is comfortable typing plain questions and does not want to memorize syntax.

With the JFrog plugin for Claude Code, he keeps working the way he already does. Once the plugin is installed and authenticated, users interact with Claude Code in natural language as usual. Requests that are relevant to JFrog are routed through JFrog for action.

Both conditions matter: the plugin has to be installed, and it has to be authenticated. With those met, Sam can type an ordinary sentence such as the listing's example "Is it safe to upgrade to package-name version X.Y.Z?", putting in his own package name and version number.